Subtitle cleanup at a video-editing startup runs on Claude Opus 5 through the Claude API, and the developer wants answers with no reasoning step first. Switching reasoning off at top effort gave a 400. Deleting the setting stopped the error, but the model went on reasoning.

Both results follow from how the `thinking` parameter works on Claude Opus 5. Sending `thinking: {type: "disabled"}` returns a 400 when `effort` is `xhigh` or `max`, and it is accepted at `high` or below. Thinking is also on by default for this model, so a request that omits `thinking` runs adaptive thinking and does not disable anything.

To turn thinking off, the developer sends the explicit value together with an effort of `high` or lower:

```json
{
  "thinking": {"type": "disabled"},
  "output_config": {"effort": "high"}
}
```